**Our billing system isn't one of the connectors Claude Tag offers. Are we out of luck, or is there a way to hook it up?**

You can connect it as long as it has an HTTP API. When a service is missing from Claude Tag's **Add a connector** list, an admin adds a custom connector instead, and that route works for any service with an HTTP API.

To reach the form, go to **Organization settings > Claude Tag** at `claude.ai/admin-settings/claude-tag`. Under **Claude's access**, select the **Claude's connectors** tab, click **Add**, and pick **Custom connector**, which sits at the bottom of the list. Check the reach before saving: if the host isn't on that tab yet, the connector turns on in every workspace and channel once saved.